# How the Agent SDKs find the Claude Code CLI

An application built on the Claude Agent SDK needs a Claude Code CLI that it can run. The Python SDK starts that CLI as a subprocess, so a `claude` executable has to be located before a connection can be made. If the lookup comes up empty, the connection attempt ends in a `CLINotFoundError`.

## Python

A Python application can name the executable itself with `ClaudeAgentOptions(cli_path=...)`. When that option is absent, the SDK does its own search, which covers the `PATH` environment variable and common install locations. A failed search produces a `CLINotFoundError` whose text contains install instructions for the platform in use. If Claude Code was never installed, installing it resolves the error.

On Windows the Python SDK ranks its candidates in this order:

1. The bundled CLI. The Windows x64 wheel of `claude-agent-sdk` ships with a `claude.exe`.
2. Any native `claude.exe` that the SDK can discover.
3. A batch shim, meaning a batch script such as the `claude.cmd` that an npm install creates.

The third candidate is a dead end from version 0.2.124 of `claude-agent-sdk` on, because the SDK declines to run `.bat` and `.cmd` files and raises a `CLIConnectionError` instead. Since a real executable is preferred whenever one is available, most Windows installs never get as far as that refusal.

## TypeScript

The TypeScript SDK has two places to look. One is the platform package bundled with the SDK. The other is the path that the application supplies through the `pathToClaudeCodeExecutable` option, which plays the role that `cli_path` plays in Python.